**The Network and Console tabs in the MCP Inspector web client**

Network and Console are transport-dependent tabs of the MCP Inspector web client, and they never appear together. Network is shown for HTTP / SSE servers and gives the raw HTTP view, covering status, headers and bodies. Console is shown for stdio servers and displays what the server process writes to `stderr`. The transport of the connected Model Context Protocol server decides which of the two is present.